Every Monday, sales managers type the same questions into Amara's plain-English database tool. She doesn't want to call an embedding service again for text that it has already processed, and she is sketching her own lookup dictionary.

The Python `VectorDB` class in the Claude Cookbook guide "Text to SQL with Claude" (published September 23, 2024) already has one. The class finds schema details relevant to a question for Claude's prompt, using VoyageAI embeddings (numeric vectors of text). Its `search` method checks a dictionary named `query_cache` first:

```python
if query not in self.query_cache:
    self.query_cache[query] = self.client.embed([query], model="voyage-2").embeddings[0]
    self.save_db()
```

A new query is embedded with `voyage-2` and added to the cache, and the vector database is saved right then. A repeated query reuses its stored embedding with no call to VoyageAI. The query string is the key, so a reworded question counts as new.